**How do I tell from the audit feed whether a newly made API key can reach our whole parent organization?**

Look at the `api_key_created` activity (`APIKeyCreated` object), which the Compliance API's `GET /v1/compliance/activities` returns for each new API key. Its `restricted_to_organization` field says whether the key was restricted to the organization that created it, as opposed to being granted access across the whole parent organization. That field is an optional boolean and may be null. The same record carries `api_key_id`, the tagged ID of the created key, and an optional `scopes` array of strings listing the key's scopes.

```
GET /v1/compliance/activities?activity_types[]=api_key_created
```